# Questions and answers: sign-in hosts for Claude Desktop on 3P

**Does the allowlist exported from Egress in Claude Desktop on third-party (3P) cover every sign-in path?**
Not always. Add hosts for in-app AWS sign-in, AWS profiles that use IAM Identity Center, and whatever a credential helper script calls. Other additions can apply too: optional features, the Enterprise Admin Console, security updates for the virtual machine of tasks, Windows certificate checks, and the Sentry and earlier update hosts and ports of older versions.

**What do the Google providers need?**
Google Cloud's Agent Platform and Google Cloud (Anthropic managed) both exchange tokens through `oauth2.googleapis.com`, `sts.googleapis.com`, `accounts.google.com`, and `iamcredentials.googleapis.com`. For the Anthropic-managed provider, whose inference and model list come from `claude.googleapis.com`, this includes a helper script that runs `gcloud`.

**And Amazon Bedrock?**
Only profile auth needs `sts.amazonaws.com` and `sts.<region>.amazonaws.com`. In-app AWS sign-in and named profiles that use IAM Identity Center need `portal.sso.<sso-region>.amazonaws.com` and `oidc.<sso-region>.amazonaws.com`. Take `<sso-region>` from `inferenceBedrockSsoRegion` or the profile's `sso_region`, because it may not match the inference region.

**Is Claude Platform on AWS different?**
Its inference and model list host is `aws-external-anthropic.<region>.api.aws`. It uses the same four STS and IAM Identity Center hostnames, for AWS sign-in and AWS profiles only, and its `<sso-region>` (where IAM Identity Center is turned on) can differ from the workspace's region. IAM Identity Center sign-in also requires browser access to the AWS access portal, such as `*.awsapps.com`, and to any external identity provider that IAM Identity Center uses.

**When does Microsoft Foundry need `login.microsoftonline.com`?**
It needs that host for Entra ID auth with interactive sign-in only. Inference goes to `<resource>.services.ai.azure.com`, or to the host of `inferenceFoundryBaseUrl` if set.